Tracking precision, recall and specificity together in an eval of a Claude app means each case has three scores to store. A single `true` or `0.8` cannot serve, and the `/claude-api build-eval` report shows dashes across all metric columns when it meets one. Placing the values elsewhere on the `results.jsonl` row does not help either, since the adapter consults just one field. All ids, on all cases, must go in a dict under `grade`, for instance `{"precision": 1.0, "recall": 1.0, "specificity": 0.0}`.